Now and then, the Python logging code in a kitchen voice assistant crashes while recording why a prompt missed the cache. The comparison object is present, but the reason inside it is empty.

In cache diagnostics on the Messages API, `{"cache_miss_reason": null}` means the comparison with the previous request was still running when the response was serialized, which can happen when a response starts very quickly. The result is inconclusive. It should not be read against `usage.cache_read_input_tokens`, whether that count is high or low, and it differs from `diagnostics: null`. Check the next turn instead.

With the Python SDK, guard both levels:

```python
if (
    response.diagnostics is not None
    and response.diagnostics.cache_miss_reason is not None
):
    print(response.diagnostics.cache_miss_reason.type)

prev_id = response.id
```

Passing `prev_id` as the next request's `previous_message_id` gives the following turn its own comparison.